**The Add organization button on the source control page**

**Add organization** is the button beside the **GitHub** heading at `claude.ai/admin-settings/source-control`. It installs the GitHub App, which Claude Tag needs in order to reach an organization's repositories from Slack channels. Use it when the GitHub organization that owns a repository isn't listed on the page at all. The label changes with state: until a GitHub account is connected, the same button reads **Connect**.